To remove a Managed Agents session for good when using the Claude API through Amazon Bedrock, send an HTTP `DELETE` request to the session's own path:

```
DELETE /anthropic/v1/sessions/{session_id}
```

Replace `{session_id}` with the ID of the session being removed. This operation belongs to the Claude API beta and is named Delete Session (Amazon Bedrock). Its effect on the session is permanent.